**Post-incident review: the handbook that expired mid-cohort**

*System.* An onboarding assistant written with the Anthropic C# SDK uploads a handbook PDF to the Claude Files API once per cohort. Every question that a new hire asks becomes a message that references that one file.

*What happened.* Cohorts run for two weeks. From the second day onward, every message that pointed at the handbook failed. The upload code had been copied from a one-day prototype:

```csharp
FileMetadata temporary = await client.Files.Upload(new FileUploadParams
{
    File = new BinaryContent
    {
        Stream = File.OpenRead("doc.pdf"),
        FileName = "doc.pdf",
        ContentType = new("application/pdf"),
    },
    ExpiresInSeconds = 86400,
});
```

*Cause.* `ExpiresInSeconds` sets when a file expires, and the count begins at the upload. A value of 86400 is 24 hours, so the handbook was expired by day two. A message that references an expired file fails.

*Why no quick patch existed.* The first proposal was to extend the existing file. That option isn't available, because an expiry can't be changed after the upload. The team uploaded the PDF again and switched to the new file's ID.

*Corrective action.* The lifetime is now derived from the last day on which a message might use the file. Twenty-one days, or 1,814,400 seconds, covers a cohort with a week to spare. The figure is valid: the property takes a whole number of seconds between 3,600 (1 hour) and 7,776,000 (90 days).

*Open item.* One reviewer asked whether the short lifetime had been meant to guarantee removal of the PDF. Expiry isn't a guaranteed-deletion control. Anyone who plans to rely on it for data handling should first read File expiration in `https://platform.claude.com/docs/en/build-with-claude/files.md`.